"Is the server down, or did I mistype the name?" Kwame, a platform developer, can't tell. His scripted Claude Code run fails, saying that the MCP tool he passed to `--permission-prompt-tool` for permission decisions was not found.

Claude Code can show him which case it is. He reruns the same `claude -p` command with two more flags:

```text
--output-format stream-json --verbose
```

In the output he finds the line with `"subtype":"init"` and looks at its `mcp_servers` field. The field should list his server as `connected`. If it doesn't, the connection is the problem to fix. He also confirms that the value he passed matches the name the server exposes, which has the form `mcp__<server>__<tool>`, as in `mcp__permissions__approve`. A name that no connected server exposes produces the same error as a server that never connected.